Two pages is the length target for an acquisition target profile generated by the tear-sheet skill in the S&P Global plugin. Using all of both pages is acceptable as long as the content is substantive. A third page is allowed only in one case: the user has explicitly asked for a longer format. This limit comes from the Page Budget & Cut Order rules of the skill's Corporate Development (Corp Dev) tear sheet template.